**Does the `type` field tell me what kind of organization I have?**

*I called the Claude API's `/v1/organizations/me` and saw `"type": "organization"`. I assumed it would vary with the kind of account, and I was about to branch my code on it.*

Branching on it won't help, because the value never changes for this response. In the `OrganizationInfo` object that `GET /v1/organizations/me` returns, `type` is the object type: it labels what sort of object you received. For organizations it is always `"organization"`, which is also the field's default. To distinguish one organization from another, read the other two fields in the object, `id` (the organization's UUID) and `name` (the organization's name).